"I only wanted the lead agent to stop so I could correct the exam date. Why did all four chapter summarizers quit too?" The developer asking this builds a study-guide generator and had sent a bare interrupt.

In a Claude Managed Agents multiagent session (beta), a `user.interrupt` with no `session_thread_id` is not a primary-only stop. It interrupts every non-archived thread: the primary thread and the subagent threads where the summarizers work. Targeting one thread takes a `session_thread_id` in the event.

There is a caveat for agents with dynamic workflows on, meaning agents that can start workflow runs for work with many pieces. An interrupt that names the primary thread affects open runs and their threads in the same way as an interrupt with no `session_thread_id`. Naming the primary therefore doesn't shield an open run from whatever a session-wide interrupt would do to it.